**Q: I assumed that with Chat and Cowork unified, each employee gets one permanent cloud machine that stays running. Is that how it works?**

No. In the new unified Claude experience on Enterprise plans (the admin setting is Chat and Cowork unified), virtual machines belong to conversations. Each conversation that needs an isolated cloud environment for a longer task gets its own virtual machine, managed by Anthropic.

That machine is neither always on nor permanent. After a few minutes idle, it is stopped and its disk is saved as an encrypted snapshot. The sandbox environment expires 30 days after it was created, so the 30 days count from creation and not from the last time someone used it.